**"Nextflow not found" fix (nextflow-development skill)**

The installation guide of the nextflow-development skill, in Anthropic's bio-research plugin, lists "Nextflow not found" as a common issue. Its fix adds `~/bin` to `PATH`, the directories that the shell searches for commands, by appending an export line to the shell config file `~/.bashrc` and then reloading that file.

```bash
echo 'export PATH="$HOME/bin:$PATH"' >> ~/.bashrc
source ~/.bashrc
```